A technical writer wants her MCP server to serve files from one folder of manuals, with the file name taken from the address that the client requests. A colleague asks what stops a request from naming a file elsewhere on the disk. She is using a resource template, a URI pattern such as `example://users/{userId}` whose matched variables are handed to the resource handler, and in her case the variable becomes a filesystem path. The mcp-builder skill's Node/TypeScript SDK v2 guide, in the anthropics/skills repository, gives the rule for this case: resolve the path with `realpath`, and reject anything outside the server's root directory before reading. The order matters. Her handler first resolves the path, then checks that the result lies inside the manuals folder, and reads the file only if that check passes.